**Q: Scheduled marketing-monday runs compare to the last run, not one fixed starting point, correct?**

Correct. In the marketing-monday skill, the weekly growth briefing in Anthropic's Small Business plugin, each scheduled run is compared against the run before it. After that comparison the baseline, meaning the reference point that new results are measured against, rolls forward. This week's run therefore becomes the point of comparison for next week's run. The skill gives its reason in one clause: "change only means anything against a baseline." The competitor watchlist follows similar logic, since its default window is the time since the last run. Scheduled runs exist only after the owner has explicitly agreed to a weekly cadence.